**Which Zoom webhook events tell me a recording or transcript is ready? And are there any for user changes?**

The table of common event types in the webhook server example of the partner-built Zoom plugin (`anthropics/knowledge-work-plugins`) includes two recording events and three user events. `recording.completed` means that a cloud recording is ready. The transcript has its own event, `recording.transcript_completed`, which means that the transcript is ready. For users, Zoom sends `user.created` when a user is created, `user.updated` when one is updated and `user.deleted` when one is deleted. The example presents these as common events rather than the full set, and it points to the webhooks skill for the complete event catalog.